`chain` is the sample Python function for prompt chaining (sequential LLM steps) in the December 2024 Claude Cookbook notebook "Basic workflows". It starts with `result = input`, makes one call per prompt through the notebook's `llm_call` helper, prints each step, and returns the last result. Each step's output becomes the next step's input.

```python
def chain(input: str, prompts: list[str]) -> str:
    """Chain multiple LLM calls sequentially, passing results between steps."""
    result = input
    for i, prompt in enumerate(prompts, 1):
        print(f"\nStep {i}:")
        result = llm_call(f"{prompt}\nInput: {result}")
        print(result)
    return result
```

It demonstrates the concept and is not production code.